Deleting an entry from `tools` looks like the natural way to disable a tool, yet on the Claude API it edits the conversation that earlier `thinking` blocks were produced under, and preserved thinking reports `tool_set_changed`. Keep the definition exactly where it is. Handle any further call to that tool by returning a plain "not available" error. To tell the model that the tool has been withdrawn, send a `tool_removal` block, which works on models that accept mid-conversation `role: "system"` messages.